Kwame maintains a CI pipeline for a publishing house and is an Owner of its GitHub organization. With his token, servers under his own username go out fine, while the organization's name is unavailable and nothing tells him why.

The likely cause is the token's permissions. When a GitHub Personal Access Token (PAT) is used with the `mcp-publisher` CLI, it must let the official Model Context Protocol (MCP) Registry read the organization role. A token that can't do so still publishes to the personal namespace, but organization publishing is silently unavailable. The requirement depends on the token type:

* A classic PAT needs the `read:org` scope.
* A fine-grained PAT needs **Organization permissions → Members → Read-only**.

Kwame grants the missing permission and logs in again with `mcp-publisher login github --token <YOUR_TOKEN>`. The registry is currently in preview.